**Q: If I add connectors to my OAuth app's ongoing review, one approval covers everything, yes?**

No. Anthropic can approve a Sign in with Claude (beta) app without approving a connector, so check the **Sign-up with Claude** column for each connector separately.

To add them mid-review, look under **Connectors** on the app's **Settings** tab in the Claude Console, where **Submit for review** might be available. Use it from your organization's default workspace, and the connectors join the same review. This replaces choosing them under **Include your connectors** at publish time. The remaining work is unchanged: test each connector beforehand, and show your Claude sign-in button to everyone as soon as the app's status is **Active**.